**Harder ledgers, quieter screen**

A bookkeeping app matches bank transactions to invoices with Claude Opus 5.5 on the Claude API. A side panel shows the brief notes that the model writes before it calls a tool. The team turned effort up for messy year-end accounts, and now the panel changes less often.

Those notes are progress updates, a beta feature. Claude Opus 5.5 and the other supported models write fewer of them at higher effort. Each tool call has at most 1 update before it, and Claude can skip any of them.

The team can ask for updates in the system prompt, or count silent tool-calling steps and send a turn-scoped system message that requests one. Effort is the wrong suspect if every block is blank: the default `display` value, `"omitted"`, leaves updates empty. Setting `display: "updates"` with the `thinking-display-updates-2026-08-18` beta returns their text.